**What happens to my prompt cache if I rewrite history to turn async tool calls into ordinary ones?**

You lose part or all of it, depending on the edit. In the Claude Messages API, editing `messages` to give each async call a single final result invalidates the prompt cache from the first edited message on. If you also remove the wait tool from `tools`, the cache is invalidated from the start.

For example, if the earliest result that you replace sits in the tenth message, invalidation begins at that message, provided the wait tool stays in `tools`.

Thinking adds a second risk. If Claude's responses in the conversation have thinking blocks, these edits can also fail the prefix check, so consider that before rewriting such a conversation.